A data analyst building his first MCP (Model Context Protocol) server has opened the MCP Inspector, the browser-based testing interface, after running `uv run mcp dev mcp_server.py`. He sees `docs://documents` under "Resources" but not `docs://documents/{doc_id}`, and he worries that the second definition failed.

He is looking in the wrong list. The MCP Inspector separates the two kinds of resource. Direct resources, whose URIs are static, appear under "Resources". Templated resources, whose URIs accept parameters, appear under "Resource Templates", so that is where he should check for `docs://documents/{doc_id}`.

Clicking any resource tests it and displays the exact response structure that a client will receive. When he reads `docs://documents`, for example, the inspector shows the JSON list of file names his server returns.